**`headersHelper` trust behavior before Claude Code v2.1.238**

`headersHelper` is the shell command Claude Code runs to obtain headers for a Model Context Protocol (MCP) server. Before v2.1.238, its trust check was looser for servers in a project `.mcp.json` or at local scope. A `claude -p` or SDK session ran these helpers without checking trust, and an interactive session ran them once you had trusted a parent folder. Later versions require accepting the trust dialog for the project directory in which the server is declared.